**Q: I assumed a single-loop agent on Claude Platform gives up planning altogether, since there's no planner agent anymore. Is that right?**

No. In the single agent loop design Anthropic recommended in October 2026, the model writes its plan in context on the first turn and revises it as results arrive. Anthropic calls this the main change from a setup with an orchestrator and specialist agents: the model that writes the plan is the same one carrying it out, so it can change the plan mid-turn. Anthropic adds that the design keeps everything the agent has learned in one context, which helps with the end state many teams are working toward, an agent that understands a user's high-level goals and acts on their behalf.